The Benevity connector in Claude links Claude to Benevity's database of verified nonprofit organizations. Once it is enabled, a person can ask Claude to discover charitable organizations or to research ones they already have in mind, and Claude draws on that database to answer. It is offered to users on paid Claude plans (Pro, Max, Ultra, Team, or Enterprise).